The Zoom WebSocket event structure is the same for every event, according to the WebSockets event reference in the partner-built Zoom plugin. The top level holds `event`, a string that identifies the event type, and `event_ts`, a number giving a Unix timestamp in milliseconds. The `payload` holds `account_id`, a string with the Zoom account ID, and `object`, which carries the event-specific data.

```json
{
  "event": "event.type",
  "event_ts": 1706123456789,
  "payload": {
    "account_id": "abcD3ojkdbjfg",
    "object": {
      // Event-specific data
    }
  }
}
```